An output count of 2 tokens at the top of a stream is not the last figure that the Claude Messages API sends. In a `claude-opus-5` tool-use response about San Francisco's weather, the opening `message_start` event listed 472 input tokens and 2 output tokens. After the text and the tool call had streamed, another event gave the output count as 89:

```sse
event: message_delta
data: {"type":"message_delta","delta":{"stop_reason":"tool_use","stop_sequence":null},"usage":{"output_tokens":89}}
```

Code that logs token consumption therefore has two places to look: the `usage` field in `message_start` and the one in `message_delta`.